Nora, a grant writer, saw a colleague's Google Doc open right next to a Claude conversation. On her own laptop, using Claude on the web in a browser other than Chrome, she pastes a link and no side view appears.

The feature she saw is Claude's live editing of Google Docs, Sheets, and Slides, which displays the file in a pane beside the chat. The pane works in two setups: Claude on the web in Chrome, and Claude Desktop with the built-in browser turned on. Nora can move to either one to get it. In any other case, she finds the card that Claude shows in the chat for each file it creates or edits, and selects "Open in Google" to open the file in her regular browser.